One colleague running out of included usage doesn't stop anyone else in the organization from working with Claude, and it doesn't reduce what the others have left. The reason is how the Claude Team plan counts usage: there is no pool shared across the team. Every member's seat carries separate, per-member usage limits.